Dragging a connected folder into the Trash, or onto a different volume or drive, leaves a Claude cloud session unable to reach it, with no question asked. A disconnected drive has the same effect. Storage type matters as well: network drives and drives not formatted for Mac are excluded. Even on macOS 14 or later, Claude Desktop skips its offer to keep the folder connected in all of these situations, so the folder has to be connected again from where it now is.